**How to trace an Access Transparency event back to a Claude Messages API request**

Access Transparency on Claude Platform reports each human view of your covered content by Anthropic personnel as an `anthropic_access` event in the Compliance API Activity Feed. The event names a message, and your own logs supply the context around it.

1. **Capture the message ID at request time.** Every Messages API response body has an `id` field holding a value of the form `msg_...`. Store it.
2. **Store your metadata beside it.** Record whatever identifies the request internally, such as the application, the end user, or the conversation that produced it.
3. **Read `resource_details.id` from each arriving event.** It carries the same message ID that the Messages API returned. The relevant part of an event looks like this:

```json
{
  "type": "anthropic_access",
  "resource_details": { "type": "message", "id": "msg_0ExampleExampleExample" }
}
```

4. **Join the two.** Look up `msg_0ExampleExampleExample` in your logs, and the matching row tells you exactly which request was viewed.
5. **Schedule the job with a lookback.** Events arrive within 2 business days of the access. Give SIEM (security information and event management) alerting and scheduled exports a window of matching length, and do not assume real-time arrival.

One boundary affects which requests you can expect to see. Coverage applies to human access to content written to the Claude API on or after your enrollment date. Retroactive coverage is not guaranteed, although events about content written earlier might still show up.